Henrik, a research software engineer, wants to return to a Claude Code conversation about a simulation bug. His notes from that day do not include any identifier for the conversation, but they do include the full location of the file in which it was saved.

The path is enough. Claude Code's `--resume` flag normally takes a session ID, and it also accepts the absolute path to a session's `.jsonl` transcript file, the file that stores the conversation. Claude Code then continues the conversation held in that file.

In non-interactive mode (`claude -p`), with the shell variable `transcript_path` set to the file's absolute path, the command is:

```bash
claude -p "Pick up the simulation bug where we left off" --resume "$transcript_path"
```

The path stands in the position where the session ID would go. Henrik should supply the absolute path to the `.jsonl` file.